An engineer at a game studio is exposing internal build tools to Claude Enterprise through an MCP tunnel on Docker Compose. She has three candidates: a build-status MCP server that requires OAuth, a scratch MCP server with no login, and the authorization server that handles sign-in, which runs inside the studio network.

Routes, the named entries that map to internal servers, should lead only to MCP servers that require OAuth and, when sign-in needs it, to their authorization server. The build-status server qualifies, and the scratch server stays off the list until it requires OAuth.

The authorization server gets a route of its own, because OAuth sign-in through a tunnel needs one when that server is inside the network. The same applies to an authorization server whose source-IP allowlist blocks Anthropic.